A minor release of the Anthropic Go SDK for the Claude API can contain a backward-incompatible change. This may happen when the change touches internals that are public in a technical sense but never meant or documented for outside use, so code relying on such internals is exposed to it. It may also happen when the vast majority of users aren't expected to be affected in practice. These two cases are departures from SemVer, the semantic versioning conventions that the package generally observes.